Rather than loading all guidance upfront, Claude can pull in information at runtime and build up its context progressively as it needs more. The mechanism is plain: instructions, constraints and domain knowledge are written into a document, often in markdown, and placed in a designated directory that simple file-reading tools let Claude reach. Anthropic calls such a document a skill, as explained in "Improving frontend design through Skills" on November 12, 2025.